`ContentBlockParam` can be built from the `Json` of a response content block in the Anthropic C# SDK, which converts that block into a request block. Applied to every item in `first.Content`, where `first` is an earlier Claude API response, and finished with `ToList()`, it supplies the `Content` of an `AssistantMessageParam` for the conversation history.

```csharp
using System.Linq;

messages.Add(new AssistantMessageParam
{
    Content = first.Content.Select(b => new ContentBlockParam(b.Json)).ToList(),
});
```